A nonprofit coordinator told her volunteers that every analysis Anthropic runs on usage data is fully anonymous, and a volunteer asked whether that was really true in all cases. It is not quite accurate. Clio, Anthropic's system for privacy-preserving analysis, anonymizes and aggregates information when used for research or aggregate product-usage analysis. Anthropic also uses a different version of Clio to improve its safety systems, and results from these safety-focused Clio runs can be linked back to individual accounts. Anthropic has put strict access controls in place so that only a small number of authorized staff can view those results. The coordinator's corrected message should name both versions. Anthropic's Clio research paper describes the safety-focused version for anyone who wants more detail.